# Sending a message to a Claude Managed Agents session

A client talks to a running Claude Managed Agents session by posting events to it. The Send Events endpoint is `POST /v1/sessions/{session_id}/events`, and the path parameter names the session that should receive them. On the Claude API the full address is `https://api.anthropic.com/v1/sessions/$SESSION_ID/events`.

The simplest event is a user message. It has `"type": "user.message"` and carries its text in a `content` array made of text blocks. The request body never holds that event at the top level. It goes inside an array called `events`.

This endpoint is in beta, so the request carries a beta header alongside the version header. The curl call below uses four headers: the JSON content type, `anthropic-version: 2026-10-21`, `anthropic-beta: managed-agents-2026-04-01`, and a bearer token holding the Anthropic API key.

```bash
curl https://api.anthropic.com/v1/sessions/$SESSION_ID/events \
    -H 'Content-Type: application/json' \
    -H 'anthropic-version: 2026-10-21' \
    -H 'anthropic-beta: managed-agents-2026-04-01' \
    -H "Authorization: Bearer $ANTHROPIC_API_KEY" \
    -d '{
          "events": [
            {
              "content": [
                {
                  "text": "Where is my order #1234?",
                  "type": "text"
                }
              ],
              "type": "user.message"
            }
          ]
        }'
```

When the call succeeds, the status is 200 and the body has a `data` array listing the events that were sent. For the message above, the entry repeats the `content` and `type` from the request and adds two fields: an `id` (for example `sevt_011CZkZGPp1iBcp4kaQSihUm`) and a `processed_at` timestamp (for example `2026-03-15T10:00:00Z`).